**Running CI against Claude with no stored secret**

A team that wants its deploy pipeline to act as a Claude service account, but doesn't want to keep a secret in the pipeline, can rely on the OIDC tokens from its CI provider instead. The provider is registered with the Claude Console organization as a federation issuer, and a rule ties its tokens to the chosen service account. This mechanism is called workload identity federation. An Admin API key (`sk-ant-admin01-...`) doesn't cover it in the Admin API.